While testing her coding assistant, Ingrid notices something odd. The agent was following one approved workflow, opened a file in one of its subfolders for background, and the app began applying settings from that file's header.

The file was a nested `SKILL.md`, and the app's behaviour breaks SEP-2640, the Model Context Protocol (MCP) Skills Extension (created 2026-04-23, status Final). A skill is a directory of agent instructions with a `SKILL.md` at its root, and one skill may contain another in a descendant directory. From the enclosing skill's perspective, the nested skill's directory and files are ordinary supporting files, and reading them is ordinary reading.

A nested `SKILL.md` read this way is plain markdown. Hosts, the applications that load skills, MUST NOT act on its YAML frontmatter. Ingrid's app should hand over the text like any reference file. Giving effect to the frontmatter counts as activation, which requires fresh, explicit user consent.